**Two providers and two API keys for contextual embeddings**

Building the contextual vector database from the Claude Cookbook contextual retrieval guide (September 13, 2024) involves two services. Anthropic receives the document text so that Claude can write context for each chunk, and Voyage AI receives chunk text to compute embeddings. Each service has its own key, which can be passed as `anthropic_api_key` or `voyage_api_key`; both default to `None`, in which case `ANTHROPIC_API_KEY` and `VOYAGE_API_KEY` are taken from the environment. The Python clients are set up, along with the required `name`, in the `ContextualVectorDB` constructor.

```python
self.voyage_client = voyageai.Client(api_key=voyage_api_key)
self.anthropic_client = anthropic.Anthropic(api_key=anthropic_api_key)
self.name = name
```